**Two workflow runs, one session, budget amount "500". The first run is the expensive one. Does only that run get halted?**

Both do. In Claude Managed Agents (beta), a workflow run, meaning one execution of an agent-written program that runs many agents, spends from its session's budget. Every model request from either run counts toward that budget, and reaching it pauses all of the session's open runs. The amount is in cents, so "500" is $5.

Expect the final spend to be able to land above that figure. Each thread completes the model request it had already started, so a run can pass the budget by one request for each working thread. With 30 threads working in a run, that is up to 30 requests.